**Three stages for oversized model-call messages**

First images and PDFs are dropped, next the messages are summarized, and last the session ends for good: a self-hosted Claude Managed Agents server follows this order when one model call's messages are too large, and reaches the final stage only if the first two fail to make them fit. The threshold is 64 MiB, or `67108864` bytes, by default. It comes from `limits.max_model_request_bytes` (variable `CMA_LIMITS__MAX_MODEL_REQUEST_BYTES`). Keep a changed value at 1 MiB or above, and increase it only if a model gateway takes bigger calls.